**My handler does `e.body["error"]["details"]["error_code"]` for Claude message thread errors, and sometimes the handler itself crashes. Is there a safer way in Python?**

That path is right, but direct indexing assumes every level is present. For message threads (beta `message-threads-2026-08-12` on the Messages API), read the code from an `anthropic.APIStatusError` defensively:

```python
def error_code(e: anthropic.APIStatusError) -> object:
    body = e.body if isinstance(e.body, dict) else {}
    return ((body.get("error") or {}).get("details") or {}).get("error_code")
```

The `isinstance` check covers a body that isn't a dictionary. Each `or {}` covers a missing or empty `error` or `details`. When the error carries no code, the function returns `None`, which matches no thread code such as `thread_not_found`, so your handler can re-raise it.